The Files API and Skills API endpoints follow the Claude API's standard tier-based rate limits. The per-organization requests-per-minute (RPM) figures defined for Claude Managed Agents (beta), which are 300 and 600 for Agents, Sessions and Vaults and 60 for Environments, do not govern them. Both APIs are out of beta and need no beta header.